**`src/main.ts`, the local Node host**

`src/main.ts` is the local Node host of the Chat SDK × Claude Managed Agents quickstart (`managed-agents/chat-sdk` in anthropics/claude-quickstarts). It serves the chat page together with the API core, which is the set of `/api` routes in `src/app.ts`, from one process. The quickstart needs Node 22.9 or later, and the local server is started for development with:

```bash
npm run dev
```

By default the server listens on port `3000` and binds to `127.0.0.1`.